**Credentials for Validate Plugin Marketplace Repository**

Validate Plugin Marketplace Repository (`POST /v1/organizations/plugin_marketplaces/validate_repository`) belongs to the Plugins API for Claude Enterprise organizations and checks whether a marketplace on GitHub would synchronize into claude.ai. It accepts an Admin API key carrying either the `read:plugins` scope or the `write:plugins` scope. Two other scopes, `read:org_audit` and `read:compliance_org_data`, do not grant access to this endpoint.